Once you take over message history for an iteration of the Claude SDK tool runner (beta), meaning you modify its messages inside the loop body, the runner appends nothing from that turn. Neither the assistant message nor the tool results are added, and keeping the conversation valid becomes your responsibility. To make the turn count, supply the assistant message and a tool result yourself. In Python, where `tool_response` comes from `runner.generate_tool_call_response()` on a `tool_use` turn, that looks like:

```python
runner.append_messages(
    message,
    tool_response,
    {"role": "user", "content": "Please be concise."},
)
```